Marisol coordinates grant applications at a museum. Each quarter she drags a dozen budget sheets into a chat window one at a time, copies the answers into a new document and saves it by hand in the right directory on her laptop.

Claude Cowork's file access removes that shuffling. Claude Cowork carries out multi-step tasks on a user's behalf, and file access lets Marisol select which folders it can read from and write to. She picks her grants folder, describes the summary report she wants, and the finished work is delivered directly back to that folder.

Work on local files requires the Claude Desktop app, which is available for macOS, Windows and Linux (Debian and Ubuntu, in beta). Claude Cowork needs a paid plan (Pro, Max, Ultra, Team or Enterprise) and an active internet connection throughout the session.